Progressive disclosure divides the loading of an Agent Skill on Claude Platform into three stages. Metadata comes in at startup. The body of `SKILL.md`, the Skill's main instruction file, comes in when the Skill is triggered. Bundled resources come in as needed. Because each stage waits for its own moment, only relevant content occupies Claude's context window at any given time.